**Someone told me that Opus 4.5 and Sonnet 4.5 are "both gone everywhere". We still have prefill-based code on them. What's true?**

That overstates it. On Anthropic-operated platforms, Claude Sonnet 4.5 is retired, and all requests to a retired model fail. Claude Opus 4.5 is deprecated there. Partner-operated platforms set their own retirement schedules. The Deprecation history on the Model deprecations page gives retirement dates and recommended replacements.

Your code needs more than a new model ID. The recommended replacements for both models don't accept a prefill (an `assistant` message that you write and put last in `messages`). End `messages` with a `user` message instead. Use structured outputs for JSON that follows a schema, or describe another format in the system prompt. A system prompt instruction doesn't guarantee how the response starts, so check the text in code.